**Why do script calls stall in my Managed Agents session?**

*My agent's scripts sometimes sit there before a call starts, with no error. This is Claude Managed Agents, beta, async tools on. What holds them up?*

The server has several reasons to postpone work. It can hold back a call while other calls are running or are waiting for your answer. It can do the same while the agent is responding, listing the thread's scripts, or ending one of them.

Whole scripts can be paused as well, when a lot of output has piled up that the agent hasn't read.

Rate limits are a further cause. When your organization's sessions hit one, the server tries the script's call again later, and that thread does no other work until the retry.